# Worked Example: One User Passing Through the Probe SDK Readiness Gate

Consider a developer whose web app lets people join a Zoom meeting. The developer follows the "Probe SDK Preflight Readiness Gate" use case from the Zoom plugin, a partner-built Claude plugin found in Anthropic's knowledge-work-plugins GitHub repository. Its advice is to run Zoom's Probe SDK before join/start flows, with the aim of catching device, browser and network issues early. The walk-through below traces one user through the five stages of the flow.

**Stage 1.** Before any meeting opens, the app requests media permissions and enumerates the user's devices.

**Stage 2.** With a microphone, camera and speaker selected, the app runs targeted diagnostics on those devices.

**Stage 3.** A comprehensive network probe comes next, and the app collects the final report.

**Stage 4.** The app now applies its readiness policy, the rule that decides whether the user may go ahead. Three outcomes are possible: `allow`, `warn` and `block`. The app also presents next steps to the user at this stage.

**Stage 5.** The meeting launches only when the policy permits. If the outcome is `allow`, the user proceeds into the meeting. If it is `block`, the app does not launch the meeting, and the user has the next steps shown in stage 4.

A flow that starts a session runs through the same five stages, because the gate covers both joining and starting, and the final condition applies to meetings and sessions alike.